Sometimes the Claude Code process comes up successfully through an organization's corporate launcher, yet Claude Desktop on 3P shuts it down. This happens when the launcher (the organization's program for starting Claude Code on macOS or Linux) runs a version that Claude Desktop doesn't accept. The user gets no working Code session and sees this card instead:

```text
Your organization's launcher started a different Claude Code version
```

A much older version that exits at once produces a different card, `Your organization's launcher didn't start Claude Code`.